Working with file and note content from Zoom inside Claude involves five named tools. The two with "create" in their names are `create_new_file_with_markdown` and `hub_create_file_from_content`. The three with "get" in their names are `get_file_content`, `hub_get_file_content`, and `my_notes_get_note_content`. This set of file and note tools is part of the Zoom for Claude connector listed on the Claude marketplace.